**I heard Claude in Slack opens only a small slice of Anthropic's pull requests, maybe one in ten. Accurate?**

No, the share Anthropic gave is much higher. On the page for its webinar "How Anthropic works with Claude Tag in Slack", the company said that @Claude was opening roughly 65% of its pull requests. The same page said that Anthropic had run on @Claude in Slack for the past year. Both statements are Anthropic's own account as of that webinar page, and the percentage is an approximation that counts pull requests opened.